An insurance-claims triage tool has two jobs for Claude. The first is renaming and tidying uploaded CSV files. The second is writing a script that calls the developer's own claim-lookup tool from inside the sandbox and keeps its variables between runs.

These jobs map to different versions of the code execution tool on Claude Platform. For the tidying, `code_execution_20250825` is enough: it supports Bash commands and file operations, and it behaves the same way on every supported model. The lookup job needs `code_execution_20260120` or later. That version adds programmatic tool calling, in which code running in the sandbox calls the request's other tools, and REPL state persistence.

```python
tools=[{"type": "code_execution_20260120", "name": "code_execution"}]
```

This Python SDK entry gives both features on a model such as `claude-opus-5-6`. Claude Haiku 4.5 accepts the type, but neither added feature is available on it.